**Q: I'm writing my first helper with a retry loop for the Anthropic Python SDK. What should my `except` clause catch?**

Catch `TRANSIENT_ERRORS`, which comes from `lib/_retry.py`. The CLAUDE.md contributor guide in Anthropic's `anthropics/anthropic-sdk-python` repository sets this rule for retry loops in helpers: "Catch `TRANSIENT_ERRORS`, not `Exception`."

The guide's reason is that `Exception` is too broad. Catching it would also retry programming errors, so a bug in the code being retried would be attempted again as though it were a temporary failure. Using the named `TRANSIENT_ERRORS` constant limits the loop to the errors listed there, and programming errors are not retried.